**`no domain is permitted`: the tool stays, the calls fail**

`no domain is permitted` is text inside a `url_not_allowed` error in Claude Managed Agents (beta) multiagent sessions. It appears when the `allowed_domains` lists that combine for a listed agent have no domain in common. The affected tool, `web_search` or `web_fetch`, is not taken away from that agent. It stays available, and each call to it returns this error. The model is also told about the situation through the tool description.